The signature requirement for written copyright infringement claims to Anthropic identifies who must sign and in what form. The signer is the person authorized to act on behalf of the owner of the copyright interest. The signature itself may be physical or electronic. It is one of six items that a written claim about alleged infringement by a Claude user must contain.